`auto` is a permission policy in Claude Managed Agents under which a tool call can pause for the developer's approval. An application that chooses it needs a loop over the session's event stream that answers paused calls. In the Ruby SDK, the policy is set in the `default_config` of the `agent_toolset_20260401` entry passed in `tools:` to the beta method `client.beta.agents.create`:

```ruby
{
  type: "agent_toolset_20260401",
  default_config: {permission_policy: {type: "auto"}},
  configs: [
    {name: "web_fetch", enabled: false},
    {name: "web_search", enabled: false}
  ]
}
```